**Reference: control request changes for custom clients**

Control requests are the named commands exchanged between a client and a running session in the Claude Agent SDK for TypeScript, and each is answered by a control response. The entries below cover four changes that affect clients built at this level.

**`mcp_set_servers`**
Version 0.3.198 added the option `request_timeout_ms`. Its scope is a single MCP server, not the whole request.

**`rewind_conversation`**
New in 0.3.186. It rewinds a conversation to a previous point and includes support for a durable resume anchor.

**`stop_task`**
Version 0.3.163 changed the outcome for tasks that have already gone. When the target is `not_found` or `not_running`, the request returns success. A client can therefore send `stop_task` for a stale entry in its task list and remove that entry on success, whether or not the task was still alive.

**Permission responses through `canUseTool`**
By default the SDK sends a control response automatically for the `canUseTool` permission callback. A client that delivers the answer out of band can use two additions from 0.3.199:

1. Read `requestId` from the callback's options and use it to correlate the out-of-band response with the request.
2. Return `null` from the callback, which suppresses the SDK's automatic control response.

| Change | Minimum version |
|---|---|
| `stop_task` succeeds for tasks already gone | 0.3.163 |
| `rewind_conversation` | 0.3.186 |
| `request_timeout_ms` | 0.3.198 |
| `requestId` and `null` return | 0.3.199 |